`/clear`, which starts a fresh Claude Code session with an empty context, treats names differently depending on its argument. Run with no argument, it lets the new session keep a name you set with `--name` or `/rename`, but an AI-generated session title is not kept. Run with a name, it applies that name to the session you are leaving, and the new session starts unnamed:

```text
/clear release-prep
```